A university department's rollout team is eager to start picking permissions for Claude Enterprise. In the kickoff meeting, nobody can say who is setting up the identity provider's provisioning app, and each person assumed someone else had it.

Before deciding settings, the team should go through the six prerequisites and record two things for each: its current status and who owns getting it done. The six are two Owners for lockout insurance, the identity provider connection with single sign-on enforced, the provisioning app, a verified and claimed domain, a naming convention for groups, and an identified billing owner.

Any hard block not yet in place must be resolved first, and so must any prerequisite without an owner. The provisioning app fails both tests, since it blocks group setup and has no owner. The team assigns it and holds off on settings until it is done.